**`allowedPluginMarketplaces` in Claude Desktop**

`allowedPluginMarketplaces` is a managed configuration key of type `object[]` that Claude Desktop added in v1.17377.1 on 2026-06-30. The plugin marketplace git URLs that an admin configures in it appear under the Directory's Organization tab. At launch the key was MDM-only, meaning deployment through device management, and could not be set via bootstrap JSON. Version v1.19367.0 (2026-07-07), which marked the key as beta, added per-user delivery through the bootstrap server.